"Is there a way to get short running notes from the agent while it works?" asks a developer whose podcast-editing app calls tools for minutes at a time. Until now the app has shown canned messages such as "Still working."

Claude's thinking progress updates cover this. Setting the thinking `display` to `"updates"` makes any `thinking` block that has text a progress update the app can show. The feature is in beta and is enabled with the beta header `thinking-display-updates-2026-08-18`. With the Python SDK:

```python
response = client.beta.messages.create(
    model="claude-opus-5-6",
    max_tokens=16000,
    betas=["thinking-display-updates-2026-08-18"],
    tools=tools,
    messages=messages,
    thinking={"type": "adaptive", "display": "updates"},
)
```

Here `tools` and `messages` are the app's own tool definitions and conversation. The feature is eligible for zero data retention (ZDR), and restrictions apply to Covered Models.